"Make me a nice card and a poster" is the first draft of a florist's request to Claude. Before sending it, he realizes it says nothing about size, paper or what text should appear.

The example prompt in Claude Academy's "Create brand assets" use case shows a fuller pattern. Written for a coffee shop called Morning Ritual, it gives Claude concrete specifications for each asset:

- **Dimensions:** a 3.5" × 2" business card and an 18" × 24" flyer.
- **Contact details:** the street address and the website.
- **Print specs:** 32pt cardstock, soft-touch coating, bleeds and crop marks.
- **Aesthetic:** dawn-inspired, with soft watercolor circles, paper grain and a premium, hand-crafted feel.

The florist rewrites his request along the same lines, with his own sizes, address, paper choice and mood, and uploads his branding guidelines for Claude to match.